**Q: Can I override headers that the Anthropic PHP library adds on its own? Is anything off limits?**

Mostly yes. A value in `extraHeaders`, one of the options of `RequestOptions::with()` in the Anthropic PHP SDK, replaces the header of the same name, and that holds even for headers the SDK sets by default. Pass this as the call's `requestOptions` argument:

```php
RequestOptions::with(extraHeaders: ['my-header' => 'value'])
```

Certain headers don't follow that rule. `Authorization` is one example: when the client obtains its token from a CLI sign-in or from Workload Identity Federation, the SDK fills in `Authorization` itself. In those two setups, don't count on `extraHeaders` to control that header.